The Bronto connector gives Claude direct access to a user's live telemetry. According to Bronto's listing in the Claude marketplace, when asked what is happening in production, Claude works the way an engineer would. It finds the relevant datasets, inspects their schemas and field values, builds precise filters, and then either searches raw events or aggregates them into trends and percentiles. The user describes what they are looking for and does not need the query language up front.